**The getting-started skill**

getting-started is one of the seven skills in the Google Merchant Center by Markifact plugin for Claude. It teaches how to use the Markifact plugin to discover and run marketing operations, how to select connections and accounts, and how to work with files. The plugin's marketplace listing says to use this skill "for onboarding or guidance on the plugin's workflow."